`agent_toolset_20260401` is the toolset pinned by the agent in the docker-memory demo of Anthropic's claude-quickstarts repository, because it is the toolset that the container's `worker.py` serves. A server-default toolset includes tools that the worker does not own, and with it the session stalls with a message like `tool 'repl' not owned by this runner`. The agent's configuration contains:

```yaml
tools: [{type: agent_toolset_20260401}]
```